Being left out of `marketplace.json` does not exempt an Anthropic plugin folder from review: each pull request checks all folders under `/plugins`, listed or unlisted. A plugin whose files live in some other repository, by contrast, falls outside these checks entirely. This is how the README describes the reach of the checks in anthropics/claude-plugins-official, the GitHub home of Anthropic's own plugins for Claude.